Shoppers ask a phone-buying advisor about handsets announced in August 2026, and the developer wants to know whether Claude Sonnet 5.5 can be expected to know them. He has been guessing from the model's release date of September 28, 2026.

The figure to check is the reliable knowledge cutoff, which is the date through which a Claude model's knowledge is most extensive and reliable. For Claude Sonnet 5.5 it is June 2026, and the training data cutoff is June 2026 too. August announcements come after both dates even though they precede the release, so details of those handsets belong in the prompt.

Claude Sonnet 5.6, the current Sonnet model, has a later reliable knowledge cutoff of October 2026, as does Claude Opus 5.6.